The `tags` attribute on a Workspace, as returned in the `items` list of the `anthropic_workspaces` data source in the Anthropic Terraform provider, holds user-defined tags. Its type is Map of String, so each tag is a string key paired with a string value. One naming rule applies: keys may not begin with `anthropic`. The attribute is read-only in this data source.